**How can I tell if a project thread is still hooked up to my laptop? And what happens if I close the lid or quit the app?**

Look at the thread's header. While a Claude Code project thread (Projects is in public beta) runs on your computer through Remote Control, a laptop icon there shows whether the computer is connected. Click the icon to see which folder the thread is using, or to turn the connection off.

Sleeping and quitting have different results. While the computer is asleep, the thread pauses. If the Claude desktop app or the `claude remote-control` command quits, the thread stops. Cloud threads behave differently: they keep going after you close your laptop.